Code that loops over the output of `query()` in the Python Agent SDK does not receive one fixed class. An item may be user input (`UserMessage`), an assistant response (`AssistantMessage`), system metadata (`SystemMessage`), or the final result with cost and usage (`ResultMessage`). It may also be a `StreamEvent`, a `RateLimitEvent` or a `ConversationResetMessage`. The SDK's name for the union of all seven is `Message`.

```python
# inside an async function
async for message in query(prompt="Create a Python web server"):
    print(type(message).__name__)
```